# How to Flash and Pair the claude-desktop-buddy Desk Pet

claude-desktop-buddy is Anthropic's example firmware for a desk pet that talks to the Claude desktop app over BLE (Bluetooth Low Energy). These steps take a board from blank to connected.

**1. Check the board.** The firmware is written for ESP32 using the Arduino framework. Its display, IMU (motion sensor) and button drivers come from the M5StickCPlus library, so it runs as written only on an M5StickC Plus. Other hardware needs a fork that replaces those drivers to match its pin layout.

**2. Upload the firmware.** Install PlatformIO Core, the tool used for flashing, and run:

```bash
pio run -t upload
```

A device that has been flashed before should be erased first:

```bash
pio run -t erase && pio run -t upload
```

After the firmware is running, the stick can also wipe everything itself: hold A → settings → reset → factory reset → tap twice.

**3. Turn on developer mode.** In the Claude desktop app, choose Help → Troubleshooting → Enable Developer Mode.

**4. Connect.** Choose Developer → Open Hardware Buddy…, click Connect and select the device in the list. The first time, macOS asks for Bluetooth permission, and that request has to be granted.

**5. Fix discovery if the list lacks the stick.** Press any button so that the stick is awake, then open the stick's settings menu and confirm that bluetooth is on.

After pairing, the bridge between app and device reconnects automatically whenever both sides are awake.